# Code review: a compaction setting in a Claude Code subagent definition

A teammate proposes this frontmatter for a Claude Code subagent, hoping to make it compact early while it reads large files:

```yaml
---
name: log-reader
description: Reads long log files and reports the errors it finds
autoCompactWindow: 50000
---
```

**Comment 1: is the field needed?** Subagents already compact automatically once their own context nears the auto-compact window, the threshold that triggers compaction. `CLAUDE_AUTOCOMPACT_PCT_OVERRIDE` covers subagents too. Keep the field only if this one agent should compact earlier than that.

**Comment 2: the number is too small.** `autoCompactWindow` takes a plain integer of `100000` or more, on v2.1.296 or later. To see whether Claude Code ignored a value, run `claude --debug` in the shell and look for `invalid autoCompactWindow` in the debug log. Suggested change:

```yaml
autoCompactWindow: 200000
```

**Comment 3: a valid number can still do nothing.** Confirm that `200000` is lower than the window this subagent would inherit, since an equal or higher value produces no change. Also confirm that nobody plans to run an entire session as `log-reader` through `--agent` or the `agent` setting, where the field has no effect.

**Comment 4: verify with the transcript.** After a long run, open the subagent's transcript file and find the compaction events:

```json
{"type": "system", "subtype": "compact_boundary", "compactMetadata": {"trigger": "auto", "preTokens": 167189}}
```

The `preTokens` figure tells you how many tokens the subagent had used before it compacted.